Every request to the Claude API's List Compliance Groups endpoint (`GET /v1/compliance/groups`) has to carry one string header that cannot be omitted: `anthropic-version`. A second string header, `x-api-key`, may be left off. The call below includes the required header and omits the optional one, sending a compliance API key in an `Authorization` header:

```bash
curl https://api.anthropic.com/v1/compliance/groups \
    -H 'anthropic-version: 2026-10-21' \
    -H "Authorization: Bearer $ANTHROPIC_COMPLIANCE_API_KEY"
```